The email-and-cloud arc is Anthropic's model for how lawyers will likely adopt AI tools such as Claude. It has three stages: initial caution, then a reasonable-care standard, then mainstream adoption. With email and cloud storage, bar regulators first worried about client confidences passing through a third party's servers, and the consensus became that lawyers may use them with reasonable care in selecting and supervising the vendor. Anthropic describes this path as likely for AI, an expectation held as of June 2026.